**Q: Is there a simple rule for when to send `anthropic-workspace-id`? We hold a mix of Claude keys and I keep guessing.**

Look at the scope of the Developer API key and at which API you're calling.

- **Key scoped to the organization, Claude API request:** the header is required every time, because the key works in several workspaces and the request has to name one.
- **Key scoped to one workspace, Claude API request:** the header is optional. If you include it, the value must be that key's own workspace, so it can't redirect the key elsewhere.
- **Admin API request:** leave the header out. The Admin API refuses it.

Attaching the header to every outgoing call is therefore unsafe if some of those calls go to the Admin API.